**Manual as the starting mode before 19.56994.0**

**Manual** is the permission mode in which every new scheduled task in the Claude tab starts on releases of Claude Desktop on third-party (3P) earlier than 19.56994.0. A scheduled task is a prompt that runs in a new session at each scheduled time. Updating the app doesn't change the mode of a task that already exists, so a task that is in **Manual** before the update is still in **Manual** after it. A new task also doesn't take the mode that the user last picked for a session.